Claude Sonnet and Claude Opus are available to customers building voice agents on Vapi, an enterprise voice agent platform, as the intelligence layer of their own agents. Customers can select either one via the direct Anthropic API or Amazon Bedrock. This option exists in addition to Composer, Vapi's Claude-powered setup assistant. The Vapi case study described Claude as among the most heavily used models across Vapi's enterprise customer base.